Marta teaches pottery and recently built a site where students sign up for classes. Several people have told her they "couldn't figure it out," which gives her nothing to fix. She needs someone to walk through the site and say plainly what goes wrong. TheySaid's listing in the Claude marketplace describes how its plugin handles this: AI testers navigate the product under test, surface friction points (places where a user gets stuck or slowed down), and deliver plain-language findings that, in TheySaid's words, "you can act on immediately." For Marta, that means launching a TheySaid usability test on her sign-up site and reading back a description of the trouble spots written in ordinary language rather than research jargon.